The `Authorization` header that Claude sends is removed by Claude Tag once the request matches a Bundle credential of type `bearer`, `basic`, `gcp_service_account_key` or `oauth2_jwt_bearer`. These are the four types that the Claude Tag API (beta, Claude Enterprise organizations only) can add, update and delete. The removal doesn't depend on the header that the credential uses: it also happens when the credential puts its secret in a different header.